`sensitive` is an optional property of a `user_config` field (an install-time setting) in an MCPB v0.4 manifest. When it is `true`, the value is stored in the OS keychain and masked in the UI. The name is `sensitive`, not `secret`, and no `secret` field exists in the schema.

```json
"apiKey": {
  "type": "string",
  "title": "API Key",
  "description": "Your service API key. Stored encrypted.",
  "sensitive": true,
  "required": true
}
```